# Reference card: the `ant profile` subcommands

`ant` is the command-line tool for the Claude API. It keeps each sign-in under a *profile*, a named set of settings with its own stored credentials. The `ant profile` command group reads and edits that state directly.

| Subcommand | Purpose |
|---|---|
| `ant profile list` | Inspect: show the profiles |
| `ant profile get` | Inspect: read a profile |
| `ant profile set` | Edit: write a key |

## Shape of an edit

An edit names the key, then the new value, then the target profile:

```bash
ant profile set <key> <value> --profile <name>

# For example:
ant profile set workspace_id wrkspc_01... --profile other-ws
```

## Writable keys

Six keys are writable with `ant profile set`. They are easier to remember in three pairs:

| Pair | Keys |
|---|---|
| Organization and workspace | `organization_id`, `workspace_id` |
| URLs | `base_url`, `console_url` |
| Remaining settings | `scope`, `client_id` |

The organization setting has no subcommand of its own among these three. You change it by writing `organization_id`, using the same syntax that writes `scope` or `client_id`. The URL pair covers the only two address settings on the writable list.

## Warning for `workspace_id`

Writing `workspace_id` records the target workspace in the profile's config. Credentials that were issued before the edit are left as they were, so a token for the new workspace requires running `ant auth login` again under that profile.